**I assumed the Zoom plugin's sample webhook handler answers a bad signature with a 400 and hardcodes the secret. Is that what it does?**

Neither is the case. In the authentication guide of the Zoom plugin, in Anthropic's knowledge-work-plugins repository, the sample `POST /webhooks/zoom` handler reads its secret from the `ZOOM_WEBHOOK_SECRET` environment variable. When verification fails, it responds with HTTP 401 and the text "Invalid signature", and it returns before touching the event body.

```javascript
app.post('/webhooks/zoom', (req, res) => {
  if (!verifyWebhook(req, process.env.ZOOM_WEBHOOK_SECRET)) {
    return res.status(401).send('Invalid signature');
  }
  
  // Process webhook
  const event = req.body;
  // ...
});
```

Here `verifyWebhook` is the guide's helper, which returns true when the `x-zm-signature` header matches the HMAC-SHA256 signature computed from the secret.